**Questions and answers: a daily price briefing built on the Claude API**

*Can Claude write a briefing on today's commodity prices from a prompt alone?*
No. Current prices are fresh data, in the same class as today's weather or the rows in a database. Anything that lies outside Claude's training data, or that is specific to your own system, has to be fetched by a tool.

*Which kind of tool fits public information on the web?*
A server-executed tool, which is one whose code runs on Anthropic's side. This category is the choice for web search, web fetch and a code sandbox, through `web_search`, `web_fetch` and `code_execution`.

*What does my application have to build for those tools?*
Very little. You enable the tool in the request, Anthropic handles execution, and you read the results rather than producing them. You never construct a `tool_result` block for a server tool. The response contains `server_tool_use` blocks that show what ran and what came back.

*The briefing job received `stop_reason: "pause_turn"`. Should it publish what arrived?*
It should not treat that response as the finished briefing. Server tools run in a loop on Anthropic's side, and that loop has an iteration limit. When the limit is reached while Claude is still iterating, the stop reason is `"pause_turn"` where a finished turn would carry `"end_turn"`, and the work is incomplete.

*How does the job get the rest?*
It makes another request with the same conversation plus the paused response. With that response in the history, Claude carries on from where it stopped.